Restarting an interrupted Claude app eval should neither redo saved work nor mix data from separate calls. Two guarantees are wanted: whatever was already written gets skipped, precisely that and nothing more, and no duplicate row for a repetition pairs one call's score with another call's transcript. Both follow from making resume idempotent at the level of case and repetition, the `(case, rep)` key.